**Worked example: a sales-assisted Claude Enterprise plan with Chat seats, through renewal**

A logistics company has a sales-assisted Claude Enterprise plan that was provisioned before the transition to the single Enterprise seat. Its analysts hold Chat seats and its developers hold Chat + Claude Code seats. These two types are priced differently, and both are legacy: a company signing a new Enterprise contract could not obtain either.

*The bills.* The company pays seat fees annually. Usage is a separate charge at API rates, and since the plan is sales-assisted it is billed in arrears, after the tokens have been consumed.

*A stoppage partway through a billing period.* The organization reaches its spend limit, the ceiling it set on total spending, and usage stops. An Owner has two options. Raising the limit lets work continue. Doing nothing means that usage comes back at the start of the next billing period. The Owner raises the limit and sends a follow-up question to the company's account manager, who is the contact for such questions on sales-assisted plans.

*Renewal.* When the contract next renews, the plan transitions automatically to the single Enterprise seat model. Every user moves, whichever seat type they held before, so analysts and developers end up on the same Enterprise seat. That seat includes Claude Code, Cowork, Chat and more, and it is the seat that newly signed Enterprise contracts use. The analysts who had Chat seats now hold a seat that includes Claude Code.

Ahead of the date, the company can take renewal questions to its Anthropic Contact or to the Anthropic Sales team.